Audit logs for a Claude Enterprise organization have their own export process, separate from the steps for the organization data export, which covers conversation data and user data. An Enterprise Primary Owner who wants to export audit logs follows the instructions in the Claude Help Center article "How to access audit logs."